**When brand voice guidelines exist only in the conversation**

A user may be told that newly generated brand voice guidelines are available in the current conversation only, with no file written. The condition for this is that no working folder has been set. The usual destination, `.claude/brand-voice-guidelines.md`, sits inside the working folder, and without one Claude is instructed to skip saving and explain the limit to the user. This fallback is written into the guideline-generation skill of the Brand Voice plugin from Tribe AI.